**Pre-launch checklist: confirming Claude API capacity for a new product**

Work through these items before opening a Claude-powered feature to real traffic.

- [ ] **Find the tier the organization is actually on.** A usage tier defines an organization's limits. Open the Rate limits page of the Claude Console at `platform.claude.com/spending/rate-limits` to see the tier and the current limits. On Claude Platform on AWS and Claude Models on Google Cloud (Anthropic managed), the page displays **Custom tier** for everyone, whatever the real tier is.
- [ ] **Check for the Evaluation tier.** An organization that is new, or has little usage history, may begin there with limits below the published standard ones. Anthropic uses these starting limits to prevent fraud and abuse, and they grow automatically as history builds up.
- [ ] **Compare the forecast with the limits.** Placement on a tier is automatic, based on usage history and account standing, and an organization can move up over time by using the API. If launch traffic needs more than the standard limits of the tier, request higher limits.
- [ ] **Test spiky traffic as well as average traffic.** Enforcement can happen over shorter intervals than the stated one. A limit of 60 requests per minute (RPM) might be applied as 1 request per second, so a short burst can produce rate limit errors.
- [ ] **Review the money side.** The Spend limits page at `platform.claude.com/spending/spend-limits` shows the monthly spend cap and lets the organization set its own spend limit.
- [ ] **Avoid promising throughput equal to the limit.** Each number is a maximum allowed usage, and it does not guarantee a minimum capacity.